Grace builds an upload screen where architects attach drawings and long specification files. Her backend measures each bundle before sending it to Claude, and she needs a list of the payload-related failures to handle.

The Claude API's beta `POST /v1/messages/count_tokens` endpoint counts tokens in a message, including images and documents, without creating it. It can return six request-body and media codes as the value of `error.details.error_code`. Five have HTTP status 400:

- `request_body_encoding_invalid`
- `request_body_encoding_unsupported`
- `request_json_values_limit_exceeded`
- `document_text_limit_exceeded`
- `media_processing_failed`

The sixth, `request_body_too_large_after_decoding`, has HTTP status 413. Grace writes one handler case for each string and a default case, because the endpoint has other codes and can also return the general HTTP errors.